Plugin sharing in Claude is the feature that lets a user give specific people in their organization a plugin that the user uploaded or created. Anthropic describes its status as generally available. Two account types are covered, Team and Enterprise, and the place where the feature is offered is Claude apps.